**The `content` list in Amazon Bedrock messages**

`content` in a message for Claude on Amazon Bedrock is a list because one message can hold different types of content: text, images or other media. That design is what allows multimodal requests. A user message might contain an image block in png format with source bytes, followed by the text "What's in this image?". A text-only message keeps the same list form, as in this Python example for boto3:

```python
user_message = {"role": "user", "content": [{"text": "What's 1+1?"}]}
```